**What happens when TaskGet is given a bad ID?**

*If Claude looks up a task that doesn't exist, what does the `TaskGet` output look like? I'm handling results in the Python Agent SDK.*

The `task` value is `None` when the ID isn't found, so guard against that before reading any fields. `TaskGet` takes a single input, the `taskId` string. For an ID that exists, `task` holds `id`, `subject`, `description`, `status` (`"pending"`, `"in_progress"`, or `"completed"`), and two lists of strings, `blocks` and `blockedBy`. Here `output` is the tool's result dict:

```python
task = output["task"]
if task is None:
    print("No such task")
else:
    print(task["subject"], task["blockedBy"])
```